**Q: Is there any risk in letting Claude pull documents from a connected app? It's only reading a file, so it seems harmless to me.**

There is a risk. A file that comes from an app can contain text written to mislead Claude. With file transfers through connectors, which are in beta, a file saved in a chat is one that Claude can open, so its contents can reach Claude.

Connect only apps you trust. Saving a file also follows the permission you set for that connector tool, so review that setting for each app you connect from the connectors directory.